A real-estate portal has an agent that passes listing descriptions to a copy-editing agent. It now faces a backlog of hundreds of listings, and the developer wants the agent to fan the job out in the background. No prompt wording gets it to do so. Its configuration holds `"multiagent": {"type": "coordinator", "agents": [...]}`.

The type is the limit. In Claude Managed Agents (beta), the older `coordinator` type delegates only to the agents it lists and can't start workflow runs. A workflow run is the server's background execution of a program, written by the agent, that runs many agents in phases and combines their results. This feature, dynamic workflows, needs the newer type: `multiagent: {"type": "multiagent_20261001", "workflows": {"type": "enabled"}}`. The developer moves the agent over by sending the whole new block in one `agents.update()`. On Amazon Bedrock that move isn't possible, since `multiagent` there takes only `coordinator`.